**After a service account rotation, look at what the old account started**

A platform team swaps out the service account that its backend used to launch Claude agents and revokes the old account's Google Cloud access. The sessions that the old account created and that are still running don't stop, and its scheduled deployments keep their schedule. The same holds when a person is offboarded. For this reason, Claude Managed Agents on Claude Models on Google Cloud (Anthropic managed) calls for a review of all sessions and deployments created by any user being removed or service account being rotated.